Predicting how many tokens a piece of text will use is a practical skill, since tokens are how Claude usage is measured. Claude Academy teaches that skill along with what a token is and how tokens encode meaning. The entry that does so, listed under "Going deeper" in the "How AI works" collection, is "Tokens: why some inputs cost more than others."